Testing a legal-intake bot against a deliberately slow network, a developer notices that a dropped connection earns one more renewal attempt while a timeout earns none, and considers adding a retry loop around the function. This behavior in Anthropic's Python refresh sample for Linked billing (Claude Platform OAuth, beta) is intended:

```python
if lost:
    if time.monotonic() - started > SECOND_REQUEST_DEADLINE_SECONDS:  # 4
        raise hold_error(connection_id, "A refresh got no usable answer.")
```

`lost` means the first send might have taken effect, `started` marks when it began, and `hold_error` builds a `RefreshOnHoldError`. Each call sends the refresh token twice at most, with the identical request, and the second send is skipped past 4 seconds. A 10-second read timeout is always beyond that, so it raises immediately. Leave the loop out: a replaced refresh token arriving at `auth.claude.com` after 30 seconds ends the customer's link and revokes every token.